The discover-brand skill in Tribe AI's Brand Voice plugin for Claude Cowork gives four tips for working with Gong sales calls. It advises focusing on successful calls, since they represent brand voice that works, and comparing the language of top performers with that of average performers. It also says to look for consistent opening lines and closing patterns, and to note objection-handling language, which reveals brand positioning under pressure.